Does a lower score always mean worse code? A developer of a school-bus tracking app assumes so after seeing Claude Opus 5.5 with Claude Haiku 5.5 subagents trail Claude Opus 5.5 alone in Anthropic's October 2026 coding benchmark on Claude Managed Agents. The failure rules show that more than test results went into the score.

An attempt counted as a failure if a safety check stopped it, if the platform's safeguard refused a turn, or if the evaluation voided it because it could not confirm that its safety checks saw every step. Voided attempts fell only on subagent configurations: 72 of 2,010 with the delegation prompt, 57 of them in one run.

The three-hour limit was also treated differently. With subagents, an attempt cut there counted as a failure, while the one such attempt of Claude Opus 5.5 alone at `medium` had no result and was left out.